Zero data retention (ZDR) eligibility for Claude's structured outputs is qualified, and restrictions apply to Covered Models. Prompts and Claude's outputs are not stored. The one item that is cached is the JSON schema, which is kept for up to 24 hours since its last use. Strict tool use, enabled by setting `strict: true` on a tool, comes under the same terms because it uses the same grammar pipeline as structured outputs.